**Questions and answers: connector categories in the Small Business plugin**

*Does Anthropic's Small Business plugin prefer particular vendors?*
No. Its connector map defines gates, the conditions for a skill's connected path, by category, and no vendor ranks above another. MYOB, NetSuite, QuickBooks, Xero and Zoho Books are ledgers. PayPal, Square and Stripe are payments connectors. HubSpot, Monday.com, Salesforce and Zoho CRM are CRMs. Shopify and Square, which hold orders and stock, are storefronts.

*What counts as Mail or as a file store?*
Gmail or Microsoft 365 counts as Mail, and Google Drive or Microsoft 365 counts as a file store. A single Microsoft 365 connector covers both. It is absent from the plugin's manifest, as is Salesforce, and the owner adds each as a custom connector.

*What does Mail open?*
It meets the requirement of `inbox-manager`, whose fallback is pasted or forwarded email text. It is also one of three ways into `ticket-deflector`, alongside a payments connector or a CRM, and that skill falls back to pasted text.

*Is Mail enough for `hiring-screener`?*
It is not, because the connected path needs Calendar too. The fallback accepts resume uploads and returns drafts for manual send.

*Can a business with only Shopify pass a gate that mentions a CRM?*
It can when the gate reads "a CRM, a payments connector, or a storefront." Shopify or Square alone satisfies that wording, since order history records who bought what and when.